**Trying the setup before creating a real bot**

Daniel leads a small agency that builds websites for restaurants. He has heard that messages can be pushed into a live Claude Code session, and he wants to see how the pieces fit together before anyone registers a Telegram or Discord bot for the team.

Claude Code offers the fakechat quickstart for exactly this stage. It belongs to the channels feature: a channel is an MCP server, installed as a plugin, that pushes events into a running session. Fakechat gives a hands-on demo of that plugin flow before a real platform is connected.

Once Daniel has seen the demo, he can move to Telegram, Discord or iMessage, the platforms included in the research preview. Each supported channel plugin requires Bun, and if his agency is a Team or Enterprise organization, it must explicitly enable channels.